**Connecting callbacks to agent events**

To make the Claude Agent SDK call your functions on an event, build a mapping from event names (`'PreToolUse'`, `'PostToolUse'`, `'Stop'` and others) to arrays of matchers. Every matcher carries callback functions and, optionally, a pattern that filters when they run. Python expresses the mapping as a dictionary and TypeScript as an object. Pass it as the `hooks` field of `ClaudeAgentOptions` in Python or of `options` in TypeScript, as in this TypeScript fragment, where `myCallback` is defined elsewhere:

```typescript
options: {
  hooks: {
    PreToolUse: [{ matcher: "Bash", hooks: [myCallback] }]
  }
}
```